**Why would Claude care about my system prompt when I hand back a thinking block? Surely the block stands on its own.**

It doesn't stand alone. The reasoning inside a thinking block is about exactly the content that preceded it in the request: the `system` prompt, the `tools` definitions, and every earlier message. That preceding content is called the block's prefix.

On models with preserved thinking, such as Claude Opus 5.6 and Claude Haiku 5.5, the Claude API's prefix check compares this prefix when you send the block back. So the system prompt is part of what the check looks at, along with your tool definitions and the message history up to that block.